**`aiohttp.ConnectionTimeoutError` in the Anthropic SDK for Python**

`aiohttp.ConnectionTimeoutError` maps to `httpx.ConnectTimeout` in `AIOHTTP_EXC_MAP`, the exception mapping in the `transport.py` of the httpx-aiohttp library vendored in the Anthropic SDK for Python. Upstream httpx-aiohttp has no entry for this exception. The SDK's copy includes one so that a connect timeout keeps the type that upstream gives it.

| Version | `aiohttp.ConnectionTimeoutError` maps to |
|---|---|
| Vendored in the SDK | `httpx.ConnectTimeout` |
| Upstream | no entry |